**Polar Analytics: a data layer between commerce platforms and Claude**

Polar Analytics is a plugin listed in the Claude marketplace. Its purpose is to gather a commerce brand's data in one place and connect that data to Claude. Polar, the company behind it, calls itself "the trusted data layer for commerce brands."

The plugin starts from data sources. Its listing names Shopify, Meta, Google and Klaviyo, and it counts 45+ other sources beyond those four. Polar Analytics connects them into what Polar calls a unified semantic layer, a single layer that sits over all the connected sources. Three things come with that layer:

1. Validated metrics.
2. Custom business rules.
3. Cross-platform attribution, meaning the assignment of credit for results across more than one platform.

Polar ties this design to a specific problem, which it names the "different answer every time" problem. By Polar's account, the plugin eliminates it by applying three parts of the brand's own setup to every query: its business definitions, its exclusions and its attribution logic. The important words in the claim are "every query." The rules are described as a constant that governs each question, so a brand that has connected Shopify and Meta, for example, would have the same definitions, exclusions and attribution logic applied whenever Claude is asked about that data. The statement that this removes inconsistent answers is Polar's own claim about its product.